A modeling specialist has built a spreadsheet for a newly covered stock and wants to know which of his numbers will end up as tables in the published document, and at what depth.

The Task 5 quality checklist of the initiating-coverage skill (Anthropic's anthropics/financial-services repository) lists seven mandatory tables: the Page 1 financial summary, a full income statement of 40-50 line items, revenue by product at 20-30 rows, revenue by geography at 15-20 rows, comparable companies with a statistical summary, DCF (discounted cash flow) assumptions, and a scenario comparison. Another 5-13 tables come on top, which matches the report's overall target of 12-20. Claude reads the data from his Excel tabs with the XLSX skill and creates the Word tables with the DOCX skill.